**Q: I set my Google Cloud project and assumed that was enough, but `AnthropicGoogleCloud()` in Python throws an error. What's missing?**

Most likely the workspace ID. On Claude Models on Google Cloud (Anthropic managed), where Anthropic operates the Claude API behind your Google Cloud project, the beta SDK client also needs the ID of an Anthropic workspace. It reads that from `ANTHROPIC_GOOGLE_CLOUD_WORKSPACE_ID`:

```bash
export ANTHROPIC_GOOGLE_CLOUD_WORKSPACE_ID=wrkspc_...
```

The requirement is lifted in one case: when you set the base URL through `ANTHROPIC_GOOGLE_CLOUD_BASE_URL`. If the client has neither a workspace ID nor a base URL, it raises an error. Check that the variable is visible to the process that runs your code, or pass `workspace_id` to the Python constructor.